**Glossary: terms for clients of Managed Agents workflow runs**

Entries apply to Claude Managed Agents, under the `managed-agents-2026-04-01` beta header that the SDK sets automatically.

**Dynamic workflow run.** A job the agent starts for work with many pieces, carried out by threads in the session's shared container.

**Open run.** A run that hasn't ended. A paused run is still open.

**`session_thread_id`.** On a tool-use event from a run, the field naming the run thread that made the call. It is useful for logs and display, and your answer doesn't need it.

**`tool_use_id` / `custom_tool_use_id`.** The identifier that goes in your answer to a run thread's call. Send it alone.

**Void call.** A call still waiting on your client when the run finishes with that thread or ends. The server records no result for it and can reject a later tool result with a 400. A late tool confirmation gets a 200, but that status doesn't show that the tool ran. An interrupt is a different case: afterward the call might still be waiting for you.

**Thread `usage`.** The place to find what a run consumed. Each of the run's threads reports its own `usage`, whereas `workflow_run` events hold no usage figures.

**`workflow_run_open`.** An error code delivered with a 400. `sessions.update()` returns it when you change the session's `agent` while any run is open, paused or not. Interrupting doesn't clear it, since an interrupt ends no run. An archive or delete might also be refused with this value in `error.details.error_code`, no matter which status the session shows, although the server might instead accept the request and end the run.